# Decision Guide: Which Zoom MCP Tools Does a Zoom Doc Request Need?

The partner-built Zoom plugin in Anthropic's knowledge-work-plugins repository contains a skill called zoom-mcp. Its "Create a Zoom Doc" example shows which MCP (Model Context Protocol) tools to call for a document request. Two questions decide the route.

**Does the request create or retrieve a Zoom Doc?** In either case, the skill says to use the dedicated `zoom-docs-mcp` server. By the skill's account, the official documented docs tools are `create_file_with_content` and `get_file_content`.

**For a new document, where does the material come from?** Creation always runs in the same order: gather the content, then call `create_file_with_content`. The skill attaches a condition to the first step. If the material is meeting content, the Zoom MCP retrieval tools `search_meetings` and `get_meeting_assets` come first.

The example's three sample prompts can be sorted by that condition:

- "Create a Zoom Doc with the action items from today's planning meeting." The action items are meeting content, so retrieval precedes creation.
- "Search for the product review and publish the recap as a Zoom Doc." This prompt asks for a search outright, and the recap is published afterward with `create_file_with_content`.
- "Turn these Markdown notes into a Zoom Doc." Here the user supplies the notes. The condition about meeting content concerns material that has to be fetched from a meeting, so the supplied notes serve as the gathered content for the creation call.